The "Team" and "Shared with me" tabs are where a removed member's shared projects appear in a Claude Team or Enterprise organization. "Team" lists a project that the member shared with the entire organization, and remaining members can view or edit it depending on their permissions. "Shared with me" lists a project shared with specific users only, for those users. In the new version of projects (beta), projects instead stay with the removed account, and other members can't open them.